A planetarium wants a short caption for every object in its new dome show, and nobody needs the captions until rehearsals. The developer would like to hand Claude the whole list and collect the text later. The Message Batches API on Claude Platform fits: a batch is a group of requests submitted together and read back once it has ended.

In the Anthropic Rust SDK, the work is four steps on one handle:

```rust
let batches = client.messages().batches();
```

1. Build one `BatchCreateRequest` value per caption.
2. Submit them with `batches.create(requests).await?`.
3. Poll `batches.retrieve(&batch.id).await?` until `processing_status` equals `MessageBatchProcessingStatus::Ended`.
4. Read the output with `batches.results(&batch.id).await?`.

A batch can take up to 24 hours, so the developer stores `batch.id` after step two. Results arrive in any order, so step four matches each caption to its object by `custom_id`.